Three values exist for a tool's `permission_policy` in Claude Managed Agents (beta). `always_allow` has the server allow the call, `always_ask` holds it for your approval, and `auto` has the server evaluate it. Most tools should use `auto`. Choose `always_ask` when a tool's changes outside the sandbox cannot be undone, or when relayed end-user text or text in a tool result should not suffice to run it. In Python, one entry of the agent toolset's `configs` looks like this:

```python
{
    "name": "write",
    "enabled": True,
    "permission_policy": {"type": "auto"},
}
```